A robotics startup controls both its private identity provider and its fleet-telemetry MCP server, which Claude Enterprise reaches through an MCP tunnel. The developer is happy to edit what both servers publish to get OAuth sign-in working.

**Split metadata** suits this. The authorization server's metadata and the MCP server's `/.well-known/oauth-protected-resource` list one hostname for browsers and a tunnel hostname, which only Claude can reach, for Claude.

It fits when none of the cases for the alternative, Tunnel OAuth configuration, applies. That means no clients on the company network read either document to sign in, both documents are editable, tunnel hostnames in them are acceptable, and the authorization server doesn't add its own issuer to the redirect after sign-in, as Keycloak does.

The trade-off is that the `issuer` changes for each application that validates it, and connected members might need to connect again.